A Claude Platform team that already sends encrypted prompts, responses, and model reasoning to a bucket may want Safety Cases and readable Transcripts to land there too. The Enterprise Frontier Safeguards beta allows it on the first save or afterward, under a condition that depends on the cloud: on Google Cloud Storage the Data retention page must show the setting, and on Amazon S3 the bucket must be able to receive them. You do it by picking the **Sealed Safety Data storage** bucket under **Safety Case and Transcript storage**.